# Design note: request settings for a tool-using assistant on Claude Sonnet 5.5

**Context.** The assistant calls the Claude API from Python, uses several tools per task, and has extended thinking enabled, which makes Claude return its reasoning in thinking blocks.

**Why thinking is on.** The team wants to see when Claude reaches for a tool instead of internal knowledge, how it proceeds through tasks that need multiple tool calls, and what it makes of each tool result. The accepted trade-off is that thinking combined with tool use can consume more tokens and take longer to respond.

**Display.** On Claude Sonnet 5.5, `display` defaults to `"omitted"`, under which thinking blocks come back with empty thinking text. Since the goal is to read the reasoning, the assistant sets `"display": "summarized"` in the `thinking` parameter.

**Effort.** Current models offer no token budget for thinking, so `output_config={"effort": ...}` is the control, and the level is picked to fit the task:

- `"low"` and `"medium"`: faster and cheaper, with less depth.
- `"high"`: the default, used here for ordinary tasks.
- `"xhigh"` and `"max"`: reserved for the hardest problems.

Thinking tokens count toward `max_tokens`, so that limit leaves headroom.

**Consistency within a conversation.** The system prompt, the tools and the thinking configuration should be the same on every call of one conversation. The assistant therefore defines its settings once and reuses them for the first request and each follow-up, together with an unchanged system prompt and tools array.

```python
MODEL_NAME = "claude-sonnet-5-5"
MAX_TOKENS = 16000
THINKING = {"type": "adaptive", "display": "summarized"}
OUTPUT_CONFIG = {"effort": "high"}
```